**Piloting Claude Code's browser sign-in with a single group**

An administrator may want to try browser sign-in for Claude Code with one group of developers first on a connection that uses the Entra broker. This option is available if the organization has a parent organization. The same two switches are needed: **Allow sign-in from Claude Code in terminals and IDEs** and **Allow Claude Code to sign in with the browser instead of the Entra broker**. For the pilot, they are turned on in the **Claude Code** section of that group's policy.